A stadium runs its scoreboard content agent on hardware in its own control room. Staff cancel a pending graphics upload, see it marked as failed, and assume that nothing will reach the screens.

That assumption is unsafe. In a Claude Managed Agents (beta) session with async tools, a call that waits on you for an answer can be closed before you give one. The server closes it when it ends the script that made the call. It also closes it when you update the agent's tools on the primary thread and remove the call's tool.

In a self-hosted sandbox, though, a worker can still run a call that the server closed, such as when it next claims the session. Don't rely on the close to prevent the upload. If the action must not happen, the stadium's own systems have to block it.